# Walkthrough: a team with a Microsoft Foundry API key sets up self-hosted Claude Managed Agents

A platform team already has a Microsoft Foundry resource at `research-lab.services.ai.azure.com` and an API key for it. After getting access to self-hosted Claude Managed Agents through its Anthropic account team, it installs the server, which starts out sending model calls to the Claude API.

**Picking the value.** The team looks at what `inference.provider` accepts. The default, `anthropic`, uses the Claude API and `ANTHROPIC_API_KEY`. `bedrock` would mean Amazon Bedrock and an AWS credential, and `vertex` would mean Claude Models on Google Cloud (Google managed) and Google Application Default Credentials. `gateway` is for a model gateway the team runs itself, authenticated with a key or token that the gateway accepts. `foundry` fits, and it accepts either a Foundry API key or Microsoft Entra ID.

**Writing the settings.** `inference.foundry.resource` takes the resource name, which is the hostname's part before `.services.ai.azure.com`:

```yaml
inference:
  provider: foundry
  foundry:
    resource: research-lab
```

**Supplying the key.** The settings file holds no Foundry credential, because the server reads it from the environment, in `ANTHROPIC_FOUNDRY_API_KEY`. On its Docker Compose test install, the team passes that variable to the server. On its Kubernetes install, the key goes in the `cma-server-upstream` Secret. Before editing the Secret, the team opens its server values file to look for `earlierNames: true`, since that setting gives the Secret a different name. The line is absent, so `cma-server-upstream` is the right place.